**Seeing how members progress in Claude Academy courses**

An organization that wants to know how far its members have come in Claude Academy courses can read that progress through the Claude API, one record per member and course. Access depends on the kind of organization: it has to be a Claude Enterprise organization, and HIPAA readiness must not be enabled. A Claude Platform (Claude Console) organization is excluded. The records are called Academy Enrollments, and the beta endpoint that returns them is List Academy Enrollments:

```
GET /v1/organizations/academy/enrollments
```